Two questions sort the Claude API calls that sandbox code makes. Does the call use a key that another organization owns? Is it one of the calls documented as failing with a key from any organization? A yes to either means the call has to leave the sandbox, and the fact that it works at the moment earns no exemption. The answers produce the list of calls to move, which drives the rest of a migration out of `limited` cloud sandboxes in Claude Managed Agents (beta).